A restriction on the instructions, on the output, or on both explains each of the seven typical products that Claude Platform classifies as non-promptable rather than promptable. Hotels or flights from an inventory, listings from a catalog, and source-checked airline answers share the reason "limited output". A category from the developer's list and descriptions written from product data share "fixed output". A meeting summary falls under "limited instructions", and the "Approved" or "declined" result of a fraud check falls under "limited instructions and output". These four labels are the reasons attached to the non-promptable examples.